Webhooks, WebSockets, GraphQL and AI Services / Scribe are four features that the `build-zoom-rest-api-app` skill (partner-built Zoom plugin, anthropics/knowledge-work-plugins) lists for the Zoom API. Webhooks send real-time notifications for 100+ event types. WebSockets give persistent event streaming without public endpoints. GraphQL, which is in beta, accepts flexible queries at a single endpoint, `v3/graphql`. AI Services / Scribe transcribes files and archives through Build-platform JWT-authenticated endpoints.